To make replies look alive, the developer of a pet supply shop's Claude support chatbot wrote a trick: wait for the finished answer, then reveal it a few letters at a time. Shoppers still sit through the full wait before the first letter shows.

Real streaming delivers the text progressively, and it takes four steps to implement:

1. Use the Anthropic Streaming API to support streaming responses.
2. Prepare the front end to handle incoming chunks of text.
3. Show every chunk when it arrives, which simulates real-time typing.
4. Add a mechanism that saves the full response, so a shopper who navigates away can view it on returning.

The third step replaces the home-made animation, since the typing effect now follows the arrival of the text. The fourth step covers a shopper who leaves mid-answer to check a bag of dog food and comes back to the chat.